**Q: Porting the cert-signing step for a Claude MCP tunnel proxy from Mac to PowerShell. What changes?**

Apart from shell syntax, two things change. Here is the macOS/Linux sequence from the MCP tunnels quickstart (research preview on Claude Platform), which assumes the CA files and the extensions file `data/tls.ext` already exist:

```bash
openssl req -newkey rsa:2048 -nodes \
  -keyout data/tls.key -out /tmp/server.csr \
  -subj "/CN=${TUNNEL_DOMAIN}"
openssl x509 -req -in /tmp/server.csr \
  -CA data/ca.crt -CAkey data/ca.key -CAcreateserial \
  -out data/tls.crt -days 90 -extfile data/tls.ext

chmod 644 data/tls.key
```

In Windows PowerShell, the certificate signing request (CSR) goes to `data/server.csr` instead of `/tmp/server.csr`, in both commands, and there is no `chmod` step. The domain is written as `$env:TUNNEL_DOMAIN`, and lines continue with backticks.